The word compaction, on Claude Platform, means replacing older context with an automatically written summary as a conversation or task nears the context window limit. The result is a longer effective context for long-running work. One form of it, threshold compaction (beta), is fully automatic: the developer puts a token threshold on the request, and the API produces the summary once input tokens reach that threshold.